**`alg`, `typ` and `kid` in a Managed Agents grant header**

`alg`, `typ` and `kid` are the three fields in the decoded header of a workload authorization grant, the short-lived JWT that Anthropic signs for an agent in Claude Managed Agents:

```json
{
  "alg": "ES256",
  "typ": "oauth-wag+jwt",
  "kid": "key-..."
}
```

`alg` names the signature algorithm and must equal the `alg` of the signing key, currently `ES256`. `typ` carries the type `oauth-wag+jwt`, and `kid` identifies the issuer's key. This is a beta feature available by request.